A product counsel who rarely handles cross-border questions reads a customer's data contract and asks what kinds of legal arrangement could cover sending the data abroad.

Those arrangements are called transfer mechanisms, and the dpa-review skill in the privacy-legal plugin of Anthropic's claude-for-legal repository names examples of them: Standard Contractual Clauses (SCCs) in their applicable version and module, the UK Addendum or IDTA, BCRs, and derogations. The list is given as examples. When a Data Processing Agreement (DPA) contemplates cross-border transfers, the skill tells Claude to work out, for each origin/destination pair, which mechanism is required or available. For SCCs, that includes identifying the version and module that apply. The skill also directs Claude to verify that the answer is current, since SCC versions change.